The Console session viewer is a no-code tool for inspecting Claude Managed Agents sessions. Open it from the Console sidebar by choosing **Managed Agents** and then **Sessions**. It lets you debug a session without parsing the event stream yourself, which makes it the place to look first. Access is limited to Developers and Admins.